**Checking that remote video is on before subscribing (Zoom Video SDK, Windows)**

Whether a remote participant has video on is read from the user's video pipe in the Zoom plugin's Windows rendering example. The code gets the pipe, then tests the `isOn` field of its video status. A missing pipe is treated the same way as video that is off:

```cpp
IZoomVideoSDKRawDataPipe* pipe = user->GetVideoPipe();
if (!pipe || !pipe->getVideoStatus().isOn) {
    return;
}
```

Two other conditions end the work before this test is reached: a null user, and a user who already has a window recorded in `m_userWindows`. The method guarded by all three is `VideoCanvasManager::SubscribeToUser()`.